Which identity does the pod actually present? A developer at a bike-share operator inherited a GKE cluster with Workload Identity and isn't certain which Google account the repair-note summarizer runs as, or whether it matches what Anthropic was told to accept.

For Workload Identity Federation (WIF) to the Claude API, the check is to decode the identity token from inside the workload:

```bash
curl -sS -H "Metadata-Flavor: Google" \
  "http://metadata.google.internal/computeMetadata/v1/instance/service-accounts/default/identity?audience=https://api.anthropic.com&format=full" \
 | jq -rR 'split(".")[1] | gsub("-";"+") | gsub("_";"/") | @base64d | fromjson'
```

The `curl` call fetches the Google-signed token from the metadata server, and `jq` prints its payload as JSON. Three claims need confirming: `iss` is `https://accounts.google.com`, `aud` is `https://api.anthropic.com`, and `email` equals the value in the federation rule, the Anthropic resource that matches token claims. Once those agree, run the exchange at `POST /v1/oauth/token`.